Marcus builds an editor extension that starts Claude Code. He wants one secret inside a credentials file hidden from sandboxed commands but swapped back in when a request goes to his build server. In testing, the whole file is hidden and the real value never arrives.

This is how Claude Code handles parent settings, the settings a host app passes at launch, on machines with `parentSettingsBehavior: "merge"`. A parent-supplied `sandbox.credentials` file entry with `mode: mask` is forwarded sentinel-only: it becomes a whole-file mask whose `injectHosts` is the empty list. The proxy therefore never substitutes the real value for a parent-supplied entry, on any platform.

Claude Code also drops all structured-masking fields, so his extract pattern is gone. That rule stops a parent-supplied pattern from displacing a stricter mask that another source sets for the same path. From his extension, Marcus can hide the file but cannot get the value injected.